Quality holds roughly steady, token usage holds roughly steady, and so does cost, yet coding tasks finish sooner on average. This outcome applies to coding agents where Claude Fable 5.1 acts as the lead and hands work to subagents, the helpers that run delegated jobs. The design choice that produces it is letting the lead agent keep working during subagent runs instead of forcing it to stop for each one.